**Q: Checking my understanding of the vault listing in Anthropic's Terraform provider: the `vlt_` string is the unique identifier, and the name is just the label people read. Have I got that right? And where do custom key-value pairs show up?**

That's right. In the `anthropic_beta_vaults` data source of the Anthropic Terraform provider (`anthropics/anthropic`, in public beta), each vault in the `items` list has an `id`, its unique ID of the form `vlt_...`, and a `display_name`, its human-readable name. Both are strings.

Key-value pairs appear in `metadata`, a Map of String holding arbitrary key-value metadata attached to the vault. All three attributes are read-only in this data source.

```hcl
data "anthropic_beta_vaults" "all" {}

output "metadata_by_id" {
  value = { for v in data.anthropic_beta_vaults.all.items : v.id => v.metadata }
}
```